**Q: Which interfaces are buried deepest in the Zoom Windows Meeting SDK?**

A: Two interfaces sit at Level 4, the maximum depth of the SDK's singleton tree, per the navigation guide in the partner-built Zoom plugin in Anthropic's knowledge-work-plugins repository. The first is `IBatchRequestContactHelper`, reached through `IAuthService` → `INotificationServiceHelper` → `IPresenceHelper`; this is the route for batch inviting contacts. The second is `IBatchCreateBOHelper`, reached through `IMeetingService` → `IMeetingBOController` → `IBOCreator`, which is the breakout room branch. The guide labels both as leaves at maximum depth. Every other branch of the tree ends at Level 3 or above, counting from the global factory functions in `zoom_sdk.h` at Level 0.